**An Alpine sandbox Dockerfile for self-hosted Claude Managed Agents, annotated**

The fragment below prepares a custom sandbox image, the image in which a worker runs one session's tools for a self-hosted Claude Managed Agents server. It assumes an Alpine base with `bash` installed and the release archive as the build context.

```dockerfile
ENV histchars=
RUN printf '\nset disable-completion on\n' >> /etc/inputrc
ENV INPUTRC=/etc/inputrc TERMINFO=/etc/terminfo HISTFILE=/dev/null
RUN test -r /etc/terminfo/d/dumb

COPY image-build/with-repositories.sh /usr/local/bin/cma-with-repositories
COPY image-build/with-egress.sh /usr/local/bin/cma-with-egress
RUN chmod +x /usr/local/bin/cma-with-repositories /usr/local/bin/cma-with-egress
```

**Placement.** The first four lines belong above any `USER` line.

**The `test` line.** The worker's `bash` reads a terminal description named `d/dumb`, and `TERMINFO` must name the directory that holds it. `RUN test -r` stops the build if the file isn't there. `/etc/terminfo` is correct for this base. If you later move to Debian, Ubuntu, or another base, find out whether `/lib/terminfo` or `/usr/share/terminfo` contains `d/dumb`, and write that directory twice: once in `TERMINFO` and once in the test.

**The copied scripts.** `cma-with-repositories` clones the session's repositories, but only when it runs before the worker, as in `cma-with-egress cma-with-repositories ant beta:worker run ...`. The archive's `kubernetes/sandbox/worker.sh` starts the worker that way on its own. Copying the file and then starting the worker without it yields a session with no repository and no error for the client.

**What the fragment omits.** Install the packages separately. The image needs `curl`, `jq`, Git 2.38 or later, and ripgrep, the program that the worker's `grep` tool uses for its searches. For Kubernetes, add an `nc` that supports `-z`, `-w`, and IPv6.